"Have the security-reviewer look at the staged changes" is a Claude Code request that calls a specialist agent by its name. Naming the agent is optional, though, because Claude routes work to it automatically any time a task matches the agent's description. Both ways of reaching the specialist become available once it has been defined as a custom subagent.